**Choosing your own Bedrock profile over a discovered one**

Henrik administers the AWS account of a publishing company. At startup, Claude Code on Amazon Bedrock discovers inference profiles automatically, but he wants Sonnet 4.6 traffic to go to an application inference profile he built himself, without asking editors and developers to change how they pick models.

An entry in Claude Code's `modelOverrides` setting does this. Overrides replace the built-in model IDs that back each entry in the `/model` picker, and on Amazon Bedrock they take precedence over any inference profiles discovered at startup.

```json
{
  "modelOverrides": {
    "claude-sonnet-4-6": "arn:aws:bedrock:us-east-2:123456789012:application-inference-profile/sonnet-prod"
  }
}
```

Henrik doesn't need to reformat the ARN. Claude Code passes values that are already provider-native, such as Bedrock inference profile ARNs or Microsoft Foundry deployment names, to the provider as-is.